Who calls a listener's methods, and who cleans the listener up, in a Zoom Windows Meeting SDK application? The Zoom plugin's guide in anthropics/knowledge-work-plugins assigns both jobs to the SDK. Application code allocates the listener with `new` and registers it, for example on the audio controller:

```cpp
audioCtrl->SetEvent(new AudioEventListener());
```

From then on the SDK keeps the object, fires its callbacks when events happen, and, by the guide's account, manages its lifecycle and cleanup. Developers do not invoke the callbacks themselves. The guide calls this arrangement the observer pattern.